**Printing just the answer from a Python tool-use script**

A command-line script that asks `claude-opus-5-6` a question often has no use for the messages in which tools get requested. It only needs the closing text. In the Anthropic Python SDK, build the beta tool runner with `client.beta.messages.tool_runner`, passing tools made with `@beta_tool`, and call `until_done()` in place of a loop over the runner. The returned message's `content` is a list of blocks, so filter on `block.type == "text"` before reading `block.text`.

```python
client = anthropic.Anthropic()
# get_weather and calculate_sum are defined with @beta_tool
runner = client.beta.messages.tool_runner(
    model="claude-opus-5-6",
    max_tokens=1024,
    tools=[get_weather, calculate_sum],
    messages=[{"role": "user", "content": "Add 120 and 45, then check Lima's weather."}],
)
final_message = runner.until_done()
for block in final_message.content:
    if block.type == "text":
        print(block.text)
```